Diego, a freelance developer, has just unboxed a new Mac. A client has handed him a Swift codebase, and he wants Claude Code to have code intelligence for it, but the machine has no developer tools yet. He wonders what to install first.

The swift-lsp plugin for Claude Code, from Anthropic's `anthropics/claude-plugins-official` repository, provides the Swift language server, SourceKit-LSP. That server is included with the Swift toolchain, so Diego needs the toolchain on his Mac. The plugin's README gives two routes for macOS. One is to install Xcode from the App Store. The other is to install Swift from the terminal:

```bash
brew install swift
```

Either route is enough, so Diego picks the command because his terminal is already open. Once the installation is done, `sourcekit-lsp` should be available in his PATH.